**Q: I train several scvi-tools models back to back in one session. How do I free up GPU memory between them and keep an eye on how much is in use?**

The scvi-tools environment reference in Anthropic's Bio-Research plugin relies on three PyTorch calls for this. Call `torch.cuda.empty_cache()` between models to clear the GPU cache. To monitor usage, `torch.cuda.memory_allocated()` reports allocated memory and `torch.cuda.memory_reserved()` reports cached memory. The example divides both values by 1e9 so that they print in GB with two decimal places.

```python
import torch

# Clear GPU cache between models
torch.cuda.empty_cache()

# Monitor memory usage
print(f"Allocated: {torch.cuda.memory_allocated() / 1e9:.2f} GB")
print(f"Cached: {torch.cuda.memory_reserved() / 1e9:.2f} GB")
```